**Q: Do Binder Gauntlet cluster jobs call out to the internet, and can I enforce that they don't?**

According to the Binder Gauntlet cluster guide (anthropics/life-sciences), no step makes an outbound call. The tools' weights are baked into the container image at build time and the inputs sit on the work volume, so a job has nothing to fetch.

On its own, that is only a property of the tools. To make it a guarantee, the guide suggests a default-deny egress policy on the namespace, meaning a rule that blocks outgoing traffic unless it is explicitly allowed. There is one condition: this works where your cluster's network plugin enforces NetworkPolicy, so check that yours does before relying on it.